**`input_transformations` on the opening request**

`input_transformations` is the array that the beta header `thinking-binding-controls-2026-08-01` adds to Claude API responses, and it's empty on a conversation's first turn. The prefix check applies to thinking blocks that a request sends back to a model with preserved thinking, such as Claude Opus 5.6, comparing the content before each block with what was recorded. An opening request has no earlier thinking to send back, so there is nothing to report, even with `prefix_mismatch_behavior` set to `"drop_block"`.